**Same proxy, two different window sizes**

Yusuf set up a proxy for his team and pointed Claude Code at it with `ANTHROPIC_BASE_URL`. A teammate on Sonnet 5.6 works through huge sessions, while another on Opus 4.6 runs out of room much sooner. Yusuf suspects the proxy is treating them unequally.

Claude Code's own rule explains it. Behind an LLM gateway or another proxy, Claude Code gives every model it recognizes the context window that model has on the Anthropic API. Models that default to 1 million tokens, namely Fable models, Sonnet 5 and later, Haiku 5.5, and Opus 4.7 and later, get it without any `[1m]` variant. Opus 4.6 reaches 1M only through its `[1m]` variant and runs at 200K otherwise.

The second teammate can run `/model claude-opus-4-6[1m]`. Claude Code can't detect a lower limit that the proxy itself enforces.